**Fixing `SYNTAX_ERROR: missing clause` in Zoho CRM (Small Business plugin)**

`SYNTAX_ERROR: missing clause` is the error Zoho CRM returns for `select Deal_Name, Amount from Deals limit 12`. Anthropic's Small Business plugin advises against reading it as a sign of a malformed query; the remedy is a permissive filter like one of these:

```
where Amount > 0
where Lead_Status != 'Not Qualified'
```

The underlying rule, given in the plugin's `crm-of-record.md`, is that a `where` is required in every COQL query, the kind of query run through Zoho's `executeCOQLQuery`.